**Uploading the same scans on every question**

Fatima's claims-review tool opens each conversation with a stack of scanned pages, and adjusters then ask short questions about them. She already uses prompt caching, yet every call still ships the full stack to the Claude API.

Caching solves only part of this. It saves the model from reprocessing the repeated start of the prompt, but each call still uploads the whole conversation for the API to validate and tokenize again.

Message threads address the remainder by keeping the conversation on the server so it doesn't have to be resent. The first call uploads everything and creates the thread; later calls send only new messages with the previous response's ID. The benefit matters more as a conversation fills with images, documents or hundreds of tool results. Threads don't cache the prompt, so Fatima should keep `cache_control` on every request.